Which authorization server document receives the tunnel hostnames in a split metadata setup for a Claude Enterprise MCP tunnel depends on the server. An `issuer` whose new value has a path like `/realms/example` puts the edit in `/.well-known/oauth-authorization-server/realms/example`. Where `/.well-known/openid-configuration` is the only document published, that one is changed. In the ordinary case, with neither condition present, the file is `/.well-known/oauth-authorization-server`.